**Repeating a custom agent's definition on resume (Claude Agent SDK)**

A follow-up query that resumes a custom subagent needs more than the session ID and the agent ID. It also has to carry the definition that the original query used, such as the description, prompt and tools of an `endpoint-finder` agent. Supply that identical definition to both queries through the `agents` parameter. This TypeScript sketch reuses one object:

```typescript
const agents = {
  "endpoint-finder": {
    description: "Locates and catalogs API endpoints in a codebase.",
    prompt: "You find and document API endpoints. Report each endpoint's path, method, and handler.",
    tools: ["Read", "Grep", "Glob"]
  }
};

const firstOptions = { allowedTools: ["Read", "Grep", "Glob", "Agent"], agents };
const secondOptions = { allowedTools: ["Read", "Grep", "Glob", "Agent"], agents, resume: sessionId };
```